A Managed Agents agent on Amazon Bedrock can have an ARN of its own, one that identifies the agent and not any IAM role, and that stays fixed. With the Anthropic Terraform provider, you read it from the `resource_arn` attribute of the `anthropic_beta_bedrock_agent` data source. Expect null there if the agent was created without an ARN.

```hcl
data "anthropic_beta_bedrock_agent" "lookup" {
  agent_id = "<agent ID>"
}

output "resource_arn" {
  value = data.anthropic_beta_bedrock_agent.lookup.resource_arn
}
```